The handover checklist for a brewery's tour-booking chatbot has three blanks: who sets the rules for data handling, where the logs appear, and how long to keep them. The bot runs on Claude in Amazon Bedrock, which serves the Messages API on the `bedrock-mantle` endpoint.

For the first blank, the answer is Amazon Bedrock. It governs data handling for this service, and AWS gives the details in [Data protection in Amazon Bedrock](https://docs.aws.amazon.com/bedrock/latest/userguide/data-protection.html).

The second blank takes two entries, because Claude in Amazon Bedrock emits logs to both CloudWatch and CloudTrail.

For the third, Anthropic recommends retaining activity logs on at least a 30-day rolling basis. That much history helps the next maintainer understand usage patterns and investigate potential issues.